The `fast-mode-2026-02-01` beta header belongs to fast mode on Claude Opus 5, where the feature is in research preview and the header is required. Claude Fable 5.2 drops that requirement for Messages API requests on the Claude API, where `speed: "fast"` is enough. The header does no harm if left in place: Claude Fable 5.2 requests that include it continue to work.